**Help, my coordinator quit delegating to my rostered agents altogether. All I did was set `subagents: {"type": "disabled"}` so it would stop inventing its own helpers. This is Claude Managed Agents (beta), `multiagent_20261001`.**

You flipped the broad switch. `subagents: {"type": "disabled"}` turns off self-defined agents and also the roster, the list of agents you picked for the coordinator. For a usable roster without invented helpers, leave `subagents` enabled and disable only the nested setting, `subagents.inline_agents`:

```
subagents.inline_agents: {"type": "disabled"}
```

That path means the `inline_agents` field inside `subagents`. If dynamic workflows are on for this agent, they need the same treatment separately: disable `inline_agents` under `workflows` and name the workers in `workflows.predefined_agents`.